**Fields of an echoed `fallback` block**

The `fallback` block that you echo back in a beta Messages API request (`BetaFallbackBlockParam`) has `type: "fallback"`, a `from` object and a `to` object. Each of those objects identifies one hop of the fallback transition through its `model` field. An optional `trigger` repeats the response block's `trigger` verbatim. The server accepts `trigger` and ignores it, so any object or `null` is allowed there. The model values below are placeholders.

```json
{
  "type": "fallback",
  "from": {"model": "<model in the response's from>"},
  "to": {"model": "<model in the response's to>"},
  "trigger": null
}
```